For months, Hana has run a small grep script over her booking app, searching for calls such as `eval(`. It never flagged the endpoint that let any logged-in user open another person's reservation by changing a number in the URL, because no suspicious string appeared in that code.

Hana writes the app with Claude Code, so its security-guidance plugin fits. The plugin has a string match on each file edit, much like her script, and it adds a model review at the end of each turn, meaning each round of her message and Claude's reply. That review reads the turn's git diff and catches issues that a string match cannot, such as authorization bypass, insecure direct object references (her reservation bug), injection, server-side request forgery, and weak cryptography. It requires a git repository, and the review model can still miss issues.